A freelance marketer helping a hardware shop plans to fill the text behind every product photo with phrases like "buy online" and "best price," hoping it lifts search traffic.

That plan runs against the catalog refresh in Anthropic's `seo-ai-visibility` skill, found in the Small Business plugin. The skill treats alt text, the written description attached to an image, as an accessibility requirement first and a search benefit second. Claude is told to describe the image for someone who cannot see it, which leaves no place for sales keywords. The skill contrasts the two styles:

```
Bad:   MERV 13 filter buy online best price
Good:  White pleated furnace filter, front view, showing the 20x25x1 size
       printed on the cardboard frame
```

The good version names the color, the object, the angle and what is visible in the photo, so a listener can picture it.